**Since `computer_toolset_20260801` takes `defer_loading` per member in `configs`, I assume I can mix true and false across members?**

The per-member placement suggests that, but mixing isn't allowed. On the Claude API, the computer use toolset (`computer_toolset_20260801`) and the browser use toolset (`browser_toolset_20260801`) each defer and expand as a single unit. As a result, `defer_loading` must resolve to the same value on every enabled member of the toolset.

Loading follows the same rule. When Claude discovers a deferred toolset through tool search, all of its enabled members load at once, not one by one. Your real choice is between deferring the whole set of enabled members and loading them all up front. Keep the setting inside `configs`, since a request that places it on the toolset entry itself is rejected.